A backend developer at a travel booking firm gets a 403 when her automation tries to take a service account out of a workspace. Her error handler prints only the status number, which leaves her guessing about the kind of failure.

Remove Workspace From Service Account, in the Claude API's beta organization API, has one endpoint-listed error code: `sandbox_egress_restricted`, returned with HTTP status 403. The code is the value of `error.details.error_code` in the response body, so her handler for `DELETE /v1/organizations/service_accounts/{service_account_id}/workspaces/{workspace_id}` should read and log that field alongside the status.

Her handler also needs to cover the general HTTP errors that any method can return, plus the 400 that archived workspaces produce. The call itself requires an OAuth access token with the `org:admin` scope and does not accept Admin API keys.